# Three Event Listener Templates for the Zoom Meeting SDK on Windows, Compared

The Zoom plugin, a partner-built Claude plugin in Anthropic's knowledge-work-plugins GitHub repository, includes a Windows reference for the Zoom Meeting SDK. That reference supplies three C++ event listener templates, which are classes whose methods respond to SDK events: `AuthServiceEventListener.cpp`, `MeetingServiceEventListener.cpp` and `MeetingRecordingCtrlEventListener.cpp`. They differ in what they watch and in how they hand control back to the application.

| Template | Main handler | Callbacks taken by the constructor |
|---|---|---|
| `AuthServiceEventListener` | `onAuthenticationReturn(AuthResult ret)` | One: `onComplete` |
| `MeetingServiceEventListener` | `onMeetingStatusChanged(MeetingStatus status, int iResult)` | Three: `onJoined`, `onEnded`, `onInMeeting` |
| `MeetingRecordingCtrlEventListener` | `onRecordingStatus(RecordingStatus status)` | No constructor shown |

The authentication listener accepts a single function pointer and keeps it in a member named `onAuthComplete`:

```cpp
AuthServiceEventListener::AuthServiceEventListener(void (*onComplete)()) 
    : onAuthComplete(onComplete) {}
```

That pointer is invoked under two conditions at once: the result must be `AUTHRET_SUCCESS`, and the pointer must not be null.

The meeting listener follows the same pattern with three pointers, all of them dispatched from `onMeetingStatusChanged`:

```cpp
MeetingServiceEventListener::MeetingServiceEventListener(
    void (*onJoined)(),
    void (*onEnded)(), 
    void (*onInMeeting)()
) : onMeetingJoined(onJoined), 
    onMeetingEnded(onEnded),
    onInMeetingCallback(onInMeeting) {}
```

By contrast, the recording listener's status handler writes log lines and calls no application callback. It has named cases for five `RecordingStatus` values: `Recording_Start`, `Recording_Stop`, `Recording_DiskFull`, `Recording_Pause` and `Recording_Connecting`. Four of them print to `std::cout`. `Recording_DiskFull` means that recording stopped because the disk is full, and it is the one case written as an error to `std::cerr`.